Hana, an epidemiology postdoc, has three frustrations with AI tools. She holds back from using them on datasets she would rather not upload, she cannot tell how an answer was reached, and she has never trusted one with more than a single step.

Claude Academy's AI Fluency for Scientists (beta) course addresses each of these. By the end, a learner can get help analyzing sensitive data without sharing the data itself. The course also teaches how to ask for answers that can be checked, with the code, the assumptions and the sources shown. Finally, it covers handing off a whole workflow and then testing whether the result can be trusted. For Hana, those three skills line up with her three complaints.